A developer who has already run `ant auth login` on a laptop needs no key in a Claude Managed Agents script. The same goes for a shell where `ANTHROPIC_API_KEY` or `ANTHROPIC_AUTH_TOKEN` is set. The Anthropic Python SDK finds any of these credentials itself, so an explicit `api_key=` is kept for the case where one particular key has to be supplied. Install the package, then call `anthropic.Anthropic()` without arguments.

```bash
pip install anthropic
```

```python
import anthropic

client = anthropic.Anthropic()
```